`YUVRawDataI420`, the raw video frame class in the Zoom Video SDK for Windows, carries metadata and reference-counting methods besides its pixel buffers. According to the API reference in the partner-built Zoom plugin (anthropics/knowledge-work-plugins), the metadata methods are `GetStreamWidth()`, `GetStreamHeight()`, `GetRotation()`, `GetSourceID()`, `GetTimeStamp()` and `IsLimitedI420()`. Rotation is one of 0, 90, 180 or 270. Reference counting uses `CanAddRef()`, `AddRef()` and `Release()`.

```cpp
virtual unsigned int GetStreamWidth() = 0;
virtual unsigned int GetStreamHeight() = 0;
virtual unsigned int GetRotation() = 0;  // 0, 90, 180, 270
virtual unsigned long long GetSourceID() = 0;
virtual unsigned long long GetTimeStamp() = 0;
virtual bool IsLimitedI420() = 0;

// Reference counting
virtual bool CanAddRef() = 0;
virtual bool AddRef() = 0;
virtual int Release() = 0;
```